The `cease-desist` skill in the ip-legal plugin of Anthropic's claude-for-legal repository sets a limit on what a cease-and-desist letter may ask for. When remedies are chosen in Step 4 of send mode, the demand must be proportionate to the harm. The skill explains that "an overbroad demand is evidence of bad faith if the matter is ever litigated."